Prompt caching on Claude Sonnet 5.5 has a minimum cacheable prompt length of 512 tokens. A prompt must reach that length before it can be cached on this model, so a 300-token prompt falls short while a 600-token prompt meets the length requirement. The number is stated for Claude Sonnet 5.5, whose Claude API ID is `claude-sonnet-5-5`.